**Required context for a Claude process flowchart**

The procedure document is the required context when Claude creates a process flowchart. The user uploads it to the chat as a file, for example a PDF. Claude reads the document and identifies three things that make up the procedure: its structure, its decision points and its flow logic. It then maps these out visually as the flowchart.